**Q: I'm new to this. What can Claude do with borrowers once the nCino Mortgage LO MCP plugin is added?**

nCino Mortgage LO MCP is a Claude marketplace plugin for loan officers who manage an nCino Mortgage pipeline, and five of its tools deal with borrowers:

- `ncino_mortgage_create_loan_borrower`
- `ncino_mortgage_get_loan_borrower`
- `ncino_mortgage_list_loan_borrowers`
- `ncino_mortgage_update_loan_borrower`
- `ncino_mortgage_send_borrower_welcome_email`

As their names indicate, the first four create, get, list and update loan borrowers, and the fifth sends a borrower welcome email. Updating borrowers is one of the tasks that the plugin's listing says loan officers can do through conversation with Claude instead of clicking through the pipeline.